The Action button, once it has been assigned the "Open Claude" control in the "Action Button" settings of the Settings app, gives access to Claude for iOS. The gesture is Hold to Open, which means the user holds the Action button to bring up the app. This way of opening Claude for iOS is available on iOS 18 and above.